A configuration error on a managed MCP server in a third-party (3P) Claude Desktop deployment can mean that the configured URL answers with an HTTP redirect. The fix is to replace the URL with the address where the server finally lives. Redirects were no longer followed as of v2.9939.2, released on 2026-09-24, and the rule applies to entries in `managedMcpServers` as well as MCP servers supplied by organization plugins.